**Setting up a cloud environment with open network access**

The Claude Cookbook's sales-proposal team (May 3, 2026), which includes a researcher agent that uses web search, ran in a cloud environment with no network restrictions. In the Claude Managed Agents beta, two config values describe that setup: `anthropic_cloud` as the environment type and `unrestricted` as the networking type. Both go in the `config` dictionary, next to a `name` such as `proposal-meridian`, of the Python SDK call `client.beta.environments.create`.

```python
import anthropic

client = anthropic.Anthropic()
config = {"type": "anthropic_cloud", "networking": {"type": "unrestricted"}}
env = client.beta.environments.create(name="proposal-meridian", config=config)
```